Kwame has triple-checked his IDs. He's building an operations overview for a chain of climbing gyms, and he copies each UUID straight from the list of organizations that Claude's Compliance API returns. Roles and groups load fine with his key, which has `read:compliance_org_data`. Yet asking for the settings in force gives 404 for every single organization.

His code may be correct. The effective organization settings endpoint, `GET /v1/compliance/organizations/{org_uuid}/settings`, is enabled per parent organization, separately from the rest of the Compliance API, so working directory calls don't show that it is available. A parent organization without access gets the same 404 Not Found as an unknown organization, an invalid UUID, or an organization outside the parent's tree, so the status code can't tell these apart. When every request returns 404, the step to take is to contact your Anthropic representative.